A Linux or WSL2 machine needs three packages before it can wrap Claude Code in whole-process isolation: `bubblewrap`, `socat`, and `ripgrep`. The third is easy to miss. Although Claude Code ships with its own bundled `ripgrep`, the standalone tool resolves `ripgrep` from PATH, which means you install it from the distribution's package manager. A Mac needs no additional packages, because Seatbelt, the built-in sandbox, does the job there. These requirements belong to the sandbox runtime, the beta research preview package `@anthropic-ai/sandbox-runtime`.